HR, IT and the wider business all read an AI usage policy, so a draft written only for lawyers would miss much of its audience. Its wording therefore has to be plain enough for non-lawyers, with legal precision carried by the cited sources and the `[review]` flags that mark choice points instead of by jargon. That instruction to Claude appears as the output scope reminder in policy-starter, a skill of Anthropic's ai-governance-legal plugin.